Where can working code be found for each layer of a Claude computer use integration? For a loop that calls the Claude API and executes tools, read `computer_use_demo/loop.py`. For code that implements the computer use tools, open `computer_use_demo/tools`. A Dockerfile defines a container suited to computer use, and a web interface ties the container, loop and tools together. All of these sit in the `computer-use-demo` directory of github.com/anthropics/claude-quickstarts, which is the computer use reference implementation.